An online bookstore's support bot runs on Claude Haiku 4.5 through Microsoft Foundry (hosted on Anthropic). It checks an order, then checks stock, and the developer wants it to weigh the first result before making the second call.

That behavior is interleaved thinking, meaning reasoning that takes place between tool calls. For Claude Haiku 4.5 and Claude Opus 4.5, its status in the Messages API is beta on Microsoft Foundry (hosted on Anthropic). The same beta status applies to both models on Claude Models on Google Cloud (Google managed).

To get it on either model, the developer uses extended thinking, which is deprecated, and sends the beta header `interleaved-thinking-2025-05-14`. The alternative is moving the bot to a model such as Claude Haiku 5.5, where both platforms offer the feature without a beta and the Messages API has it on by default.